Resumable Messages, in beta on the Claude Messages API, allow a single turn to extend over several requests. Enabling them changes how five `stop_reason` values are handled: `max_tokens`, `tool_use`, `pause_turn`, `refusal`, and `model_context_window_exceeded`. For those values, the usual steps and sample code, such as sending assistant content back after `pause_turn`, give way to the Resumable Messages procedure.